**The `COPY prompts/ ./prompts/` line**

`COPY prompts/ ./prompts/` is a line in the Dockerfile of Anthropic's archived `riv2025-long-horizon-coding-agent-demo` repository, an autonomous agent that builds full-stack applications from GitHub issues.

```dockerfile
COPY prompts/ ./prompts/
```

It bakes the prompt files into the Docker image at `/app/prompts/`. As a consequence, merging a prompt change to `main` does not by itself update the running agent. The image has to be rebuilt and pushed for the change to take effect.